A marketing director treats contesting a removed ad as routine paperwork and asks in-house counsel to have it signed by lunch. When counsel drafts it with `/ip-legal:takedown --counter`, from Anthropic's claude-for-legal ip-legal plugin, the takedown skill shows a warning box before delivery, headed "BEFORE THIS COUNTER-NOTICE GOES ANYWHERE".

This gate states that a DMCA counter-notice does two things at once. It is a statement under penalty of perjury, and it consents to federal court jurisdiction. The gate tells the signer that they are consenting to be sued in federal court in the claimant's judicial district or, if outside the US, designating a district. In its words, "This is a jurisdiction admission you make by signing." Counsel can show the director that text to explain why the signature carries litigation consequences and why the gate requires attorney review before sending.